Digital Signage library endpoints, as listed under Zoom Rooms Content in the Zoom plugin's granular OAuth scopes reference, use just two actions in their scope strings: `read` and `write`. The action is the part of a scope that follows `zoom_rooms:`. Adding, updating and deleting all map to a `write` scope, and the table contains no Digital Signage scope with an `update` or `delete` action. For example, Delete Digital Signage library playlist is listed with this scope and its `:master` variant:

```
zoom_rooms:write:digital_signage_library_playlists:admin
```